The `#security-ig` channel on the MCP Contributors Discord is where the Security Interest Group of the Model Context Protocol (MCP) builds the agenda for its monthly call. Before each call, the group's facilitators post a call for agenda in the channel. Adding a topic is open to anyone, not only to facilitators or listed participants.